**Q: Single tool call vs. "agentic loop" on the Claude API: what actually differs in the code?**

Two things. The first is repetition. A single-turn program sends a request, runs the tool, returns the result, and assumes the job is done. An agentic loop wraps the run-and-return step in a `while` loop that continues for as long as the response's `stop_reason` (the field saying why Claude stopped) equals `"tool_use"`.

The second is history. The single-turn version writes out the `messages` array again for its follow-up request, whereas the loop keeps one running list and appends to it. In Python:

```python
while response.stop_reason == "tool_use":
    # run the requested tool(s) and build tool_results
    messages.append({"role": "assistant", "content": response.content})
    messages.append({"role": "user", "content": tool_results})
    response = client.messages.create(
        model="claude-opus-5-6",
        max_tokens=1024,
        tools=tools,
        messages=messages,
    )
```

`tool_results` is the list of `tool_result` blocks produced in that pass.